**Post-incident review: an overnight Managed Agents run with a truncated log and rubber-stamped tool calls**

**Summary.** A scheduled Ruby job used Claude Managed Agents to review an authentication module overnight. Its log started partway through the work, and its handler had approved every tool call that paused.

**Cause 1: ordering.** The job called `client.beta.sessions.events.send_` and opened the event stream afterwards. The stream carries only events that occur once it is open, so the earliest ones were never delivered to it.

**Cause 2: approvals.** The agent used the `auto` permission policy, under which a call can pause until the application answers. The handler replied `allow` unconditionally, which should never be done. Nobody watches this job, so the right answer is `deny`.

**A delay in diagnosis.** The logged trace link followed the pattern `https://platform.claude.com/workspaces/default/agents/sessions/#{session.id}`. The `default` segment fits only keys in the Default workspace. This job's key belongs to another workspace, whose ID has to replace that segment.

**Fix.** The stream now opens first. The instruction goes out with the session ID as the first argument and an `events:` array holding a `user.message` hash, whose `content` is an array of blocks.

```ruby
stream = client.beta.sessions.events.stream_events(session.id)

client.beta.sessions.events.send_(
  session.id,
  events: [{
    type: "user.message",
    content: [{type: "text", text: "Review the auth module"}]
  }]
)

stream.each do |event|
  case event.type
  in :"agent.message"
    event.content.each { |block| print block.text }
  in :"agent.tool_use" | :"agent.mcp_tool_use"
    if event.evaluated_permission == :ask
      client.beta.sessions.events.send_(
        session.id,
        events: [{type: "user.tool_confirmation", tool_use_id: event.id, result: "deny"}]
      )
    end
  in :"session.status_idle"
    break unless event.stop_reason.type == :requires_action
  in :"session.status_terminated"
    break
  else
    # ignore other event types
  end
end
```

Event types in the Ruby SDK are Symbols, which is why the patterns are written as `:"agent.message"` and not as strings.